Lucía, a freelance developer, wants to see her interactive recipe scaler appear in a real Claude conversation. Her server runs on her laptop at `http://localhost:3001/mcp`, and she is unsure whether that address is enough.

It isn't. Claude on the web (claude.ai) and Claude Desktop both support MCP Apps, the interactive UIs served by Model Context Protocol servers, but for local development the server has to be exposed to the internet. She can keep running it locally and tunnel traffic through with a tool like `cloudflared`, started in a separate terminal:

```bash
npx cloudflared tunnel --url http://localhost:3001
```

The tunnel produces a URL. Lucía appends `/mcp` to it and adds the result to Claude as a custom connector under Settings, Connectors, Add custom connector.